A maintenance programmer has inherited an Android app with Zoom meetings built in by someone who has since left. She has two questions: which interfaces the meeting library offers, and whether the old code still matches the version she is working with.

Both questions lead to one file in the Zoom plugin for Claude, part of Anthropic's knowledge-work-plugins repository. The plugin's Android Meeting SDK reference, `skills/meeting-sdk/references/android.md`, says to use this reference map for interface discovery and version drift checks:

```
../android/references/android-reference-map.md
```

She consults the map to find interfaces and to check for drift between versions. The version check matters because the same Android reference notes that many Meeting SDK issues are version or parameter mismatches.